`managed-agents-2026-04-01` is the beta header required for async tools in Claude Managed Agents, and no other beta header is listed as required for the feature. A beta header gives access to experimental features before they join the standard API. Async tools, which let the agent keep working while its tool calls run, are turned on for one session by setting `async_tools` to `{"type": "enabled"}` when that session is created.